A tech lead runs agent teams in Claude Code, where a leader agent spawns teammates. After updating, she opens `/config` to choose which model the teammates should run on and can't find the row she used before.

The row is gone on purpose. Claude Code 2.1.234 removed the "Default teammate model" setting from `/config`. From that version on, agent-team teammates use the leader's model unless the spawn names one.

That leaves her two routes. If she wants the whole team on a single model, the leader's model is what the teammates will use. If a particular teammate should run on something else, the model has to be named when that teammate is spawned.